**`/status` in Claude Code**

`/status` is a command that you run inside a Claude Code session to see which model the session is currently using. Its output also displays your account information.

```text
/status
```

The status line is the other place that shows the current model, provided that you have a status line configured. To change the model after checking it, run `/model`.